**Manifest error that says where the file resolves**

Claude Code's `Plugin not loaded: its manifest ... was not read` message sometimes ends by naming the location the manifest resolves to, as in `because it resolves to /home/user/dotfiles/my-plugin/.claude-plugin/plugin.json`. That wording means a symlink leads there: either the `.claude-plugin` folder or the `plugin.json` file itself is the link. The plugin's maintainer fixes it by removing the link and putting a copy of its target in its place.